**Five servers, five areas of media work**

Five MCP (Model Context Protocol) servers come connected in a single plugin from the claude.com marketplace. Automated media workflows, called Mediaflows, are one area they cover, and AI-powered analysis of images and videos is another. The remaining three areas are structured metadata, environment configuration and asset management. The plugin that gives Claude this set of servers is the Cloudinary plugin.